There is an empty Amazon S3 bucket left over from last year's hackathon at a podcast editing company, and an admin hopes to reuse it for the safety data from the Claude workspace that writes show notes.

The feature for this is customer-owned storage in Enterprise Frontier Safeguards (EFS), which is in beta and keeps a workspace's Sealed Safety Data in a bucket in your own cloud account. The leftover bucket's name can't be used, though. In the Claude Console's **Connect storage** dialog, an Organization Admin selects **Amazon S3** and clicks **Continue**. The next step asks for the AWS account ID and AWS region where the bucket will be created, plus a name under **New bucket name**. That name must not be the name of a bucket the company already owns, so the admin picks a fresh one.